Spawning many review subagents was how Claude Code used to review code on models without tuned settings of their own. Release 2.1.274 (September 17, 2026) replaced that approach, for each such model, with leaner review prompts used inline. The command affected by this change was `/code-review`.